No copy of your encryption key exists at Anthropic, because that key never leaves your key management service (KMS). The reverse also holds: your stored data never goes to the KMS. Only data keys, which Anthropic uses to encrypt the stored data and which your key wraps, pass between the two. Those data keys and the stored data live at Anthropic, while your key and its audit log live in your cloud. This is the layout of customer-managed encryption keys (CMEK).